**`page.screenshot`, `page.content` and `page.locator` for DOM inspection**

`page.screenshot()`, `page.content()` and `page.locator()` are the three Playwright calls that Anthropic's webapp-testing skill shows for inspecting the rendered DOM. The first, given `path='/tmp/inspect.png'` and `full_page=True`, takes a full-page screenshot. The second returns the page content. The third, written as `page.locator('button').all()`, collects all buttons.

```python
page.screenshot(path='/tmp/inspect.png', full_page=True)
content = page.content()
page.locator('button').all()
```